Mei, an architect at a media company, keeps a cheat sheet for choosing how AI agents should coordinate. She has blanks for three situations: a stream of happenings with new agent types being added often, a joint investigation, and a system that must not depend on one central piece.

Anthropic's April 10, 2026 post on multi-agent coordination patterns fills them in its summary table. An event-driven pipeline with a growing agent ecosystem maps to Message Bus, in which agents publish and subscribe to events and new agents can receive work without rewiring existing connections. Shared State, a persistent store that agents read and write with no central coordinator, appears twice: for collaborative research where agents share discoveries, and for cases where no single point of failure is required. Mei writes Message Bus in her first blank and Shared State in the other two.